**`open_telemetry` and `ANTHROPIC_OPEN_TELEMETRY` in the Anthropic Python SDK**

`open_telemetry=False` is a client argument that disables the native OpenTelemetry tracing added in version 1.14.0 (2026-10-14) of the Anthropic Python SDK. The environment variable `ANTHROPIC_OPEN_TELEMETRY=false` is the other way to disable it. With tracing left on, an app that registers a global tracer provider gets SDK-created spans after upgrading, and those spans are exported with the rest of the app's traces. Requests also receive trace context headers from the global propagator.

```bash
export ANTHROPIC_OPEN_TELEMETRY=false
```